A project skill in Claude Code belongs to one repository. It is stored inside that repository at:

```text
.claude/skills/<skill-name>/SKILL.md
```

Claude Code sessions in the repository load it, and Claude follows the instructions in `SKILL.md` when the skill runs. Committing the folder to version control gives the rest of your team the same skill when they work in that repository.